# Budget memo: the line items of an advisor pairing

**To:** whoever forecasts our Claude API spend

The advisor tool is a beta feature that lets the model running a task (the executor) consult a stronger model. It adds two kinds of cost, and they behave differently.

**A fixed charge for carrying the tool.** The tool's definition adds about 1,000 prompt tokens to each request, whether or not the executor ever calls it. GPQA Diamond isolates this item, because the Claude Opus 5.5 advisor there was consulted on none of the questions. Cost per question still rose by 12% for Claude Haiku 5.5 at its default effort, `medium`, and by 25% for Claude Sonnet 5.5 at its default, `high`.

How much this item matters depends on the length of the task. A multi-turn agent loop that uses prompt caching pays the cache-read price for the definition from the second request onward. A short task finished in a single request has no later requests to get that discount on, so the overhead is heaviest there.

**A variable charge for consultations.** The frontier model supplies plans and corrections when asked, which ties its cost to how often the executor gets stuck. In an orchestrator design, where the frontier model plans, dispatches and synthesizes, the driver is different: coordination difficulty.

**A reference figure.** On Anthropic's internal agentic-coding benchmark, Claude Opus 5.5 at `high` with a Claude Fable 5.1 advisor consulted often and cost $2.92 per attempt, around 2.1 times Opus 5.5 alone at the same effort. It scored 90.1%. The 1.7-point improvement sat at the edge of run-to-run noise and was about what extra effort on Opus 5.5 buys.